The first block of a Claude API response can be the result of a server tool call from the previous turn. This happens when the earlier response paired a client `tool_use` block with a server tool call that Claude made directly and that hadn't completed. Once you reply with only the client `tool_result` blocks and the same `tools` array, the API runs the outstanding tool on that request. The result block that opens the new response belongs to the earlier, unresolved `server_tool_use` block.